Somewhere in a long list of background sessions is the one Priya started about the login page, and she can't remember what it ended up being called. Separately, her release checklist needs to know which tasks reported a merge.

Claude Code's agent view (research preview, opened with `claude agents`) has a text filter for each question, typed at the start of the dispatch input at the bottom of the screen.

`n:<text>` matches a session's name or its first prompt, so `n:login` finds her session even if the word appears only in what she first asked. `Ctrl+F` reaches the same filter. It requires Claude Code v2.1.287 or later.

`o:<text>` matches a session's result instead, so `o:merged` shows the sessions whose result contains "merged". A bare `o:` lists every session that has reported a result at all.